**My understanding is that whatever comes out of the claude-for-legal brief drafter is only a starting point and still needs a senior lawyer to go over it. Is that correct?**

Yes. The `brief-section-drafter` skill in the litigation-legal plugin of Anthropic's claude-for-legal repository lists producing a final brief among the things it does not do. Its words are: "It produces a draft. Every cite needs verification, every argument needs a partner's eyes."

That leaves two jobs for people. Each citation has to be checked, and each argument has to be reviewed by a partner. To support the checking, the skill has Claude place inline markers such as `[VERIFY: specific factual assertion]` on anything not confirmed against the record, and it treats a draft with unresolved markers as not final.